**Q: I thought the access token from Claude Code's in-app Entra ID or Workforce Identity sign-in only ever went to the cloud provider itself. Is that so?**

There are two cases where it goes elsewhere. In Claude Code 2.1.345 and later, the access token from either in-app sign-in signs model requests, so it follows those requests: to your cloud provider, or to the provider's base URL if you set one in the Enterprise Admin Console.

The second case is your OpenTelemetry collector. If **Collector authentication** is set to **Reuse the inference credential**, Claude Code sends the access token there too. Since the same token signs model requests, use that option only for a collector that you operate.